**`AADSTS9010010` on a Claude connector that uses Microsoft Entra ID**

`AADSTS9010010` is the error with which the token request fails when a remote MCP server used in Claude has Microsoft Entra ID as its authorization server and one registration step is missing. The step is to register the MCP server URL as an Application ID URI on the Entra app registration. It comes on top of the ordinary discovery requirements, such as the `401` response and the protected resource metadata, and it applies specifically to Entra ID.